**Sign-in blocked by a deactivated account or directory entry**

Deactivation in either of two places stops a person from signing in to Claude for Government: their account, or their entry in the directory. What they see in both cases is the page titled **Account deactivated**. Reactivating the person is the fix, and it falls to the administrator. Where reactivation isn't possible for the administrator, the Anthropic representative should be contacted.